Most questions sent to a houseplant-care app are easy, such as how often to water a cactus, while a few describe puzzling leaf symptoms. The developer wants Claude Sonnet 5.6 to spend as little as possible on the easy ones and wonders what she gives up.

Thinking can't be turned off on this model, so the fit is `low` effort, sent in a Messages API request to `claude-sonnet-5-6`. In Python the argument is `output_config={"effort": "low"}`. Effort is the request parameter that controls how much the model thinks.

Three things happen at `low`. Claude Sonnet 5.6 thinks less. It can skip thinking on simpler requests, though that is the model's decision and no guarantee, so her code should still handle `thinking` blocks. It also checks its work less, which is her reason to test the tricky symptom questions before using `low` for them.